**Q: I like the idea of a "definition of done" in Claude Managed Agents, but doesn't the agent end up marking its own homework in the same conversation? And what do the criteria look like?**

The grading happens elsewhere. For an outcome, which is a session's graded task, a grader is auto-provisioned in a separate context window, isolated from the agent's choices. It returns a pass/fail explanation that is fed back for the agent's next iteration.

Your criteria go in the rubric, written as markdown with explicit per-criterion checks. It can be supplied inline or as a file:

```json
{"type":"text","content":"…"}
```

```json
{"type":"file","file_id":"…"}
```

For the file form, upload the rubric once through the Files API and reuse it across sessions.